Switching an agent from one Claude model to another leaves the maturity of its hosted sandbox unchanged. Moving from `claude-opus-4-8` to `claude-fable-5-2`, for example, keeps the sandbox in beta, because beta status holds for each model that supports the feature. The feature in question is the cloud sandbox of Claude Managed Agents, which a developer configures by creating an environment whose `config` has `"type": "cloud"`.